Tomás, a mobile developer, starts some Claude Code tasks from his phone on the train, others from the browser, and a few from his terminal. When his administrator asks which of them run away from his laptop, he isn't sure how to sort them.

The term he needs is cloud session. In Claude Code, a cloud session is any session that runs somewhere other than the developer's machine. Developers start cloud sessions from claude.ai, the mobile and desktop apps, cloud scheduled tasks, and the terminal with this command:

```bash
claude --cloud
```

Where the session executes is what counts, so a task launched from his terminal with `--cloud` is a cloud session. By default, cloud sessions execute on Anthropic's infrastructure. Team and Enterprise organizations can run them inside their own network through a self-hosted environment, which is in public beta and off by default.